Ingrid maintains an automation pipeline that runs Claude Code with nobody at the keyboard. She wants her own approval logic to decide each time Claude Code asks whether an action may go ahead.

The `--permission-prompt-tool` flag fits. It names an MCP tool, meaning a tool offered by a Model Context Protocol server, that handles permission prompts in non-interactive mode. She passes the full name, in the form `mcp__<server>__<tool>`, and the tool must be on an MCP server that the run loads:

```bash
claude -p --mcp-config ./mcp.json --permission-prompt-tool mcp__permissions__approve "query"
```

Here `--mcp-config` loads the server, `permissions` is the server name, and `approve` is the tool.

Before the first turn, Claude Code waits for that tool's MCP server to connect. The wait lasts up to the `MCP_TIMEOUT` startup timeout, which is 30 seconds by default.